Instructors at a sailing school want Claude to check a public tide-table service from Slack, and the school's lone developer also wants Claude to work with the booking site's code on GitHub. His draft plan invents a dummy key for the tide service and generates a token for GitHub.

Neither item calls for a Claude Tag Bundle credential, which is a secret stored on a Bundle so that Claude can call a service requiring an API key, a password or a private key. The tide service asks for no secret, so the right step is to allow its host. GitHub has its own path too: add the repositories to the Bundle.

A credential becomes relevant only if the school later wants Claude to reach something like a keyed payments service. The Claude Tag API that adds one is a beta restricted to Claude Enterprise organizations.